A recruiting manager wants to try an AI screening tool on real applicants from among current employees for a few weeks and assumes a trial doesn't need legal review yet. Under the use-case-triage skill of Anthropic's ai-governance-legal plugin, found in the claude-for-legal repository, "We're just piloting" is a listed failure mode. A pilot that touches real employee or customer data is not exempt from triage or from impact assessment. Claude is told to apply the same classification it would give the full deployment: approved, conditional or not approved. If the resulting conditions include an impact assessment, the skill says the pilot should have one too.